**Resuming a paused code execution turn**

To let Claude carry on after the Messages API has paused a long-running turn, take the content of the paused response and return it in the role of an assistant message. Keep the tools list identical to the one in the original request, including the entry for code execution, the server tool that runs Claude's Python on Anthropic's infrastructure. Claude then continues. This step is called for when the response's `stop_reason` is `pause_turn`.